A shipping line with separate Slack workspaces for its ports runs them under one Slack Enterprise Grid. Its developer is planning to allow Claude only in approved channels, and one of them, a vessel scheduling channel, is shared across the Grid. She assumes that approval alone keeps it working.

That isn't guaranteed. The steps that turn Claude Tag off by default might turn Claude off in an approved channel that's shared across an Enterprise Grid. Those steps include an owner disabling **Enable Claude Tag in Slack** and clearing stored `enabled: true` values on workspaces and unapproved channels with the Claude Tag API (beta, Claude Enterprise organizations only).

Before the cutover, she should mark which approved channels are Grid-shared and read "Limit Claude Tag to specific channels" in the Claude Tag documentation, which covers limiting a Grid's shared channels: https://claude.com/docs/claude-tag/admins/restrict-access#limit-claude-tag-to-specific-channels.